**Q: `credential_host_restricted` when allowing a host in a Bundle's domain entry. Fix?**

Either remove that host from your request, or go to claude.ai and change the entry that blocks it. If the block entry isn't listed in claude.ai, ask your Anthropic account team.

On a domain entry request, the Claude Tag API (in beta, for Claude Enterprise organizations only) returns this `400` error when your organization blocks the host with an entry that the API can't change, such as a read-only entry. That is why the block has to be changed outside the API. You can recognize this case by the message, which begins with `match.hosts:` and calls the block entry a network rule.